Finding an important email quickly, making sense of a long conversation and keeping up with an inbox are the aims that the Claude marketplace states for connecting Gmail to Claude. Two abilities serve those aims: Claude can search the user's messages, and it can read whole email threads to supply context. Both abilities come from the Gmail connector listed in the Claude marketplace on claude.com.